A graduate student building simulation code already suspects that her own working habits make her AI usage expensive. A breakdown of costs would help, but she also wants advice on what to do differently.

The AI Adoption plugin in the Claude marketplace includes a skill called token-doctor, which offers two levels of output. First, it diagnoses where her Claude Code and Cowork spend goes and writes the result as a doctor-style terminal report. Second, it can fan out parallel Haiku subagents over her top sessions, meaning several Haiku-based agents go through those sessions at the same time. That step produces habit-level recommendations.

The subagent step is optional, and it covers the top sessions. A user who only needs the diagnosis can stop at the terminal report, while the student, who wants recommendations about her habits, would include the Haiku subagent step.